**Following user profile enforcement and program status from PHP**

To be told by webhook about a user profile's program status update, PHP developers use the event `user_profile.program_status_updated`, which organization webhook endpoints have accepted since Anthropic PHP SDK 1.7.0 (2026-11-09). Those endpoints, along with enforcement events for user profiles, first shipped in 0.61.0 on 2026-10-20. Enforcement status, actions and a filter on profiles followed in 1.1.0 on 2026-10-21. All of this builds on User Profiles, which version 0.60.0 (2026-10-20) made generally available.